**What slips through a ZDR agreement on the Claude API? My app hands data to outside tools, and I'm unsure where the coverage ends.**

Legacy zero data retention (Legacy ZDR) stops short of those outside tools. Data processed by third-party websites, tools, or other integrations is not covered. Some of those services may have similar offerings, so review the data handling practices of each one you connect.

A second gap sits on Anthropic's side: flagged content and legal holds aren't covered either. This matches how the arrangement is defined. Anthropic does not store prompts or responses at rest after the API response is returned, except where needed to comply with law or combat misuse.